**Ten Asana requests in one call, still counted as ten**

Ten sub-requests is the most that one Asana call can carry, and grouping them saves no rate-limit quota. Both the standard per-minute limiter and the concurrent request limiter count each action as its own request, and a `429` comes back for the entire batch when any single action would go over. Actions are written as `{relative_path, method, data?, options?}` inside `data.actions[]`, and results arrive as `{status_code, body, headers}` in the order requested. The asana-api skill in Anthropic's claude-tag-plugins repository documents this as the Batch API, `POST /batch`.